The check of who can read a file or an email is available in Claude Desktop on 3P 20.24353.0 or later when `managedMcpServers`, the list of organization-deployed MCP servers, has a Google Drive or Gmail server. Before Claude writes to a Google Drive file or folder, or sends an email, it can check whether people outside the organization can read that item or would get the email. For this, Claude Desktop reads the item's sharing list in Google Drive and can list up to ten of the user's own files, without asking the user. It uses only Google Drive tools that Claude can also use without asking.